**Decision guide: choosing a project tracker and a knowledge base for the Engineering plugin**

Anthropic's Engineering plugin (in the GitHub repository anthropics/knowledge-work-plugins) defines seven connector categories, each with a placeholder that its files use for the connected tool: `~~chat`, `~~source control`, `~~project tracker`, `~~knowledge base`, `~~monitoring`, `~~incident management` and `~~CI/CD`. This guide covers the two that hold a team's tickets and its written knowledge.

**Where does the team track its work?**

- In Linear, Asana, or Atlassian (Jira/Confluence): the plugin includes an MCP server for each of these under `~~project tracker`.
- In Shortcut or ClickUp: both are listed as other options for the category, with no included server.

**Where does the team keep its documentation?**

- In Notion: this is the one server included under `~~knowledge base`.
- In Confluence, Guru or Coda: these three are the other options listed for the category.

**What if the team uses Confluence?** The name appears in both categories, in different roles. Under project tracker it is part of the included Atlassian (Jira/Confluence) server. Under knowledge base it is listed as another option, next to Guru and Coda.

**What if the team's product is on neither list?** The plugin's CONNECTORS.md says that plugins are tool-agnostic and describe their workflows in terms of categories rather than specific products. While `.mcp.json` pre-configures certain servers, any MCP server in the category works. The deciding question is whether the team's tracker or knowledge base has an MCP server that it can connect.